# Decision guide: should an MCP client advertise refresh token support?

This guide applies SEP-2207 of the Model Context Protocol (MCP), created 2026-02-04. The SEP is Final and preserved as a historical record, so the current MCP specification governs where the two differ.

**Can the client store refresh tokens securely, and does it have a way to use them?** OAuth 2.1 requires clients to register their supported grant types, so the answer becomes part of the registration. In the SEP's reasoning, a client without the `refresh_token` grant lacks either secure storage or a mechanism to use the tokens. If the client has both and intends to use refresh tokens, it SHOULD include `refresh_token` in its `grant_types` metadata.

**Will the declaration be enough?** It may not be. Because client metadata is self-reported, an attacker could register a client that claims the grant in order to collect long-lived tokens. Authorization Servers MAY therefore add domain allowlists, reputation checks or verification requirements and not depend on metadata claims alone. Design the client to cope with receiving no refresh token.

**Should the client also add `offline_access`?** This scope explicitly requests a refresh token, and the client MAY add it when the Authorization Server's metadata lists it in `scopes_supported`. A client that does so should make sure the addition does not disturb other scope-related logic or trigger unexpected authorization prompts, a concern the SEP labels scope injection.

**Where were examples planned?** SEP-2207 said the official MCP SDKs would supply them. The TypeScript SDK and Python SDK were to show client-side `offline_access` scope handling, alongside an Authorization Server example of client capability checking and a client conformance test for validating SDK implementations.